The Pricing page of the Claude Platform documentation, at https://platform.claude.com/docs/en/about-claude/pricing, is the full price list for Claude models. Its coverage includes the Batch API discounts and the prompt caching rates. For Claude Haiku 4.5, the base prices are $1 per million input tokens and $5 per million output tokens, and the Batch API takes 50% off both. The price of a cache read differs by model, so it has to be looked up for the model in use.